A microbiology group leader, Lena, has avoided AI because she pictures an all-or-nothing choice: either she does a project herself, or she gives the whole thing to a machine and loses her grip on it.

The Claude Academy course AI Fluency for Scientists (beta) frames it differently. Working with AI does not mean handing over the whole job. For each piece of work, the scientist decides which parts stay with them and which parts the AI does, and the course calls making that decision well delegation. Lena could keep the design of a growth experiment for herself and ask Claude to search the literature and draft the write-up, then divide the next project in a different way.